A procurement specialist notices that she could buy Anthropic's products through her agency's cloud vendor's online catalog. She wonders whether purchasing that way brings the cloud vendor's federal security approval along with it. Anthropic's answer is no.

Two products are available on AWS Marketplace: Claude Enterprise and Claude Platform on AWS, which is the Claude API with AWS billing. Neither is authorized under FedRAMP, a certification for cloud services, and buying through AWS Marketplace does not change a product's authorization. The specialist should therefore keep Claude Platform on AWS separate in her mind from Claude in Amazon Bedrock in AWS GovCloud, which is FedRAMP High. Customers who require FedRAMP compliance must use Claude for Government or reach Claude models through Bedrock in GovCloud or Google Cloud Vertex AI with Assured Workloads.